A developer maintains a C# invoice-processing service that uploads supplier PDFs to Claude. The code was written months ago, and every file request still carries an opt-in header with the value `files-api-2025-04-14`. A new teammate asks whether the next upload feature needs to copy that header too.

It does not. The Claude Files API, which stores uploaded files so that messages can refer to them by ID, is out of beta. In the Anthropic C# SDK, it is called through `client.Files` with no beta header. This requires SDK version 12.41.0 or later, so the first step is to check the installed version and upgrade if it is older. New code then calls methods such as `client.Files.Upload` directly, and the older code that sends `files-api-2025-04-14` can be migrated off that header.